# Windows field notes for Claude Code: OAuth ports and bash skills

Three Claude Code errors have a Windows-specific side.

**Finding what holds an OAuth callback port.** Claude Code opens a local listener to receive the callback when you sign in to a remote MCP server with OAuth. If the sign-in fails with `OAuth callback port <port> is already in use`, another process has that port. The message usually suggests `lsof -ti:<port> -sTCP:LISTEN`, but on Windows the suggested command is this one:

```text
netstat -ano | findstr :<port>
```

Stop the process it reveals or wait for it to finish, then start the sign-in again, for example by selecting the server in `/mcp`.

**Hyper-V port reservations.** On Windows hosts, Hyper-V can reserve port ranges that cover the ports Claude Code picks from. Before v2.1.268, Claude Code had no fallback to a port assigned by the operating system, so `No available ports for OAuth redirect` also appeared when only its self-picked ports couldn't be bound. The message otherwise means that something, such as security software or a sandbox policy, is preventing Claude Code from listening on `127.0.0.1`.

**Skills that demand bash.** A skill can state a shell in its frontmatter. When it demands bash on a machine without it, Claude Code reports the following before running the skill's injected command:

```text
Skill <name> requires bash (`shell: bash` in frontmatter) but Git Bash was not found
```

You have two fixes. Install Git for Windows, or change the skill's frontmatter to use PowerShell:

```yaml
shell: powershell
```